Tomás is building an internal admin screen for editing the encryption keys that his organization has registered with the Claude API. He needs to decide which form fields to grey out, and when.

The rules of the Claude API's Update External Key endpoint (`POST /v1/organizations/external_keys/{external_key_id}`) give him the logic. An external key config is an organization-level record to which workspaces attach. Its `display_name`, the human-friendly label, is always editable, so that input stays enabled. Its `geo` (the data residency geo) and `provider_config` (the KMS provider identity and auth coordinates) cannot be changed once any workspace references the config, so he disables both at that point. One case is stricter and does not depend on workspaces: for a Google Cloud key, the provider and `key_name` cannot be changed at all.